Self-hosted Claude Managed Agents means running the whole Managed Agents (beta) service yourself, which goes beyond a self-hosted sandbox, where you run only the workspace for tools and code. Agents, sessions, and session history are stored on your own infrastructure. By default, each model request still sends the conversation history and tool results to Anthropic. To request access, contact your Anthropic account team.